**Q: Claude Code on macOS: "git is not installed on this Mac". Fix?**

Open Terminal and run this command:

```bash
xcode-select --install
```

It starts an installation. Let that installation run to the end, then go back to Claude Code and retry whatever you were doing when the message appeared.

The message comes up when a Claude Code step needs git and the git it finds is Apple's stand-in at `/usr/bin/git`. Real git on that Mac comes with the developer tools, which are missing, so installing them clears the error.